**Claude API skill has an eval audit checklist. When do I run it, and how do I write up what it finds?**

Run it right after building the eval and before the first paid call. It takes minutes, and it catches most wiring bugs before they waste a full pass over your cases. The minimum covers control inputs through the runner and grader, bad answers fed to the judge if there is one, an induced API error, and a look at the pilot's noise floor. For anything else the checklist turns up, keep the write-up brief and order it by severity, with the most serious finding at the top, along with an offer to fix what it found.